To get a plugin ready for the Claude plugin directory, you need a validation report that has nothing marked **Blocking**, so the last step before submitting is to read the report and fix those findings. The report comes from the step before it, selecting **Validate** in the developer portal. One more step can come ahead of both, and you may skip it: a local test for syntax and schema errors with Claude Code, Anthropic's command-line coding tool, using the `claude plugin validate` command.